`/ip-legal:invention-intake`, the invention-screening command in the ip-legal plugin of Anthropic's claude-for-legal repository, accepts a pasted or described invention disclosure, just a title, or no argument. Without a disclosure, the skill asks seven intake questions in one batch and waits. They cover what the invention is, the problem it solves, how it differs, the inventors, public disclosure, status, and technology area. A call with a description looks like this:

```
/ip-legal:invention-intake "a new cache-eviction algorithm that uses a learned model rather than LRU; conceived Q1 this year, not yet disclosed, engineering prototype in internal staging"
```